Link (Stripe's digital wallet) and Shop Pay (Shopify's wallet) let Claude Duet, the research preview of Claude that you message like a person, pay for purchases. For now both wallets are available only in Claude Duet, and you connect them inside Claude Duet itself, not in the connectors directory. Claude Duet is designed to ask you before each purchase. Every purchase is paid with a one-time card that works for that purchase alone.